**Adding a resource to the road trip planner quickstart**

The road trip planner in anthropics/claude-quickstarts takes three additions for each new Managed Agents resource. The first is one more file in `agents/`, `environments/`, `vaults/` or `memory_stores/`, with that directory added to the apply line, which currently reads:

```
ant apply --yes agents environments vaults
```

The second is one more getter in `src/lib/resources.ts`. The third is one more `archive` line in `agents/teardown.sh`.